The human-review line is the one sentence that Claude Academy's tutorial says every version of a nonprofit AI use policy needs. It is the fourth of the tutorial's six policy decisions, titled "A person checks the output." The example wording reads: "A staff member reviews anything AI produces before it is sent externally, published, or used to make a decision about a person." It applies to organizations using Claude on Team or Enterprise plans.